**Dividing work between prompt text and product photo**

Action and setting are what the words of a QuickDesign prompt should cover once a product photo is attached. The product's appearance is left to the image, since long descriptions weaken the signal that nano-banana-2 or Seedance 2.0 R2V (reference-to-video) takes from a reference. On this basis the QuickDesign skill flags the habit of writing out a product's features while also passing its photo as `@Image2`.